**We wrap all Claude API calls in aggressive retry logic. Any reason to rethink that for resumed turns?**

Two reasons. The first is cost: with Resumable Messages (beta), the Claude API bills every request that it serves, and retries count. Each resuming request, meaning one that continues a paused turn with a resumption token, also counts the earlier output as input. Since a turn can pause many times, set a budget for the whole turn and stop at your limit.

The second is repeated work. Retrying a failed resuming request can run server tools again, so a retry may do more than refetch text. Billing works the same way when the SDK resumes automatically: each of its requests is billed.